**Links pasted into user messages and `web_fetch` in Managed Agents**

When a user writes a URL in a message to a Managed Agents agent, the default settings let `web_fetch` treat that text as a source of fetchable URLs. The default shows up as null in the agent object from `POST /v1/agents`, the beta Claude API endpoint called with `managed-agents-2026-04-01`. Reading null as "blocked" would be a mistake, because it permits these URLs. The field governing this case is `user_input`, nested under `url_sources` in the `web_fetch` tool config.

```json
"user_input": null
```